**Q: If a model's knowledge is frozen, am I just stuck when I need something it was never trained on?**

You have options. Three kinds of product feature exist specifically to patch an AI model's knowledge gaps: web search, retrieval, and tool use. Retrieval includes RAG (retrieval-augmented generation) and MCPs (connections built on MCP, the open Model Context Protocol standard). Claude Academy's AI Capabilities and Limitations course groups these features together because they share a purpose: giving the model access to information it was never trained on. Without tools, a model has no access to anything after its knowledge cutoff date. To see the difference yourself, ask about a recent change in your field with web search off, then again with it enabled.